**Q: I remember Claude Code quietly giving me plain unstructured text when my `--json-schema` had a mistake, and I learned to avoid `format` entirely. Is that still how it works?**

Both memories describe versions before v2.1.205. Back then, an invalid schema passed to `--json-schema` produced unstructured output with no error, and any schema containing the `format` keyword was treated as invalid.

From v2.1.205, a schema that fails compilation makes `claude` exit with code 1 and print `Error: --json-schema is not a valid JSON Schema` with a diagnostic, without running the prompt. Schemas with `format`, such as `"format": "email"`, are now valid, although Claude Code treats the keyword as an annotation and doesn't enforce it.